**Q: I pressed Submit for review on my Sign in with Claude app and got a dialog full of extra questions. Did it go through?**

Not yet. The button on the OAuth app's page only opens the submission, and a second **Submit for review** click inside the dialog box finishes it. Between the two, the Claude Console may show up to three things:

- **Prove your domain**, where you add a TXT record, click **Check**, and click **Continue** once the domain reads **Proven**.
- **Include your connectors**, for submitting connectors along with the app's review.
- A checkbox for accepting terms, which you select if it appears.

After the final click, the status reads **In review** unless Anthropic approves the app at once. Approval opens it to any Claude user. Sign in with Claude is in beta.